After closing a tab, an escape-room chain's competitor-research agent got its next request refused by the Claude API. The homemade browser driver had removed the tab from its list without marking another as active, and nothing in the SDK complained first.

The browser toolset, in beta in the Python and TypeScript SDKs, gets a state report from the driver through the `_browser_state` method in Python or `browserState` in TypeScript. The API has rules for that report, covering unique tab IDs, the number of tabs, and having one active tab. It rejects a report that breaks them.

The SDK is not a reliable early warning. It doesn't check that IDs are unique, it doesn't check how many tabs there are, and it doesn't always check for an active tab. The driver has to keep its report within those rules itself.